**Decision guide: something is missing in an `inspection-to-capa` run**

The `inspection-to-capa` skill in the Claude for Manufacturing plugin (repository anthropics/claude-plugins-official) carries a quality finding through seven steps, from a nonconformance report (NCR) to an 8D, the eight-discipline corrective-action report. Missing inputs are not all treated alike. The questions below show what the skill tells Claude to do in four cases.

**Is it the requirement that the part violates?** This one stops the work. The chain blocks at step 2, the writing of the NCR, and Claude must never make up a requirement to get past it. The skill regards the block itself as a complete and honest outcome.

**Is it the quality document library?** At step 3, the history search, Claude reports "no searchable history available". Saying nothing is not permitted, since an unmentioned search reads as "no recurrence".

**Is it the plant's 8D template?** Claude falls back to the standard eight-discipline structure and flags that the controlled template was unavailable.

**Is it a live connector to a CMMS (computerized maintenance management system), whether Limble or another?** The skill rates this as minor for this chain. Maintenance history comes in the same scheduled export as everything else, and the maintenance-correlation check runs on that export unchanged. The difference is freshness. A repair logged after the last export will not appear on the timeline at all, so Claude names maintenance explicitly as an export-sourced input in the evidence appendix and does not let it read as live.